An administrator who wants to see which Claude Code API requests failed, and why, can read that from OpenTelemetry events. A failed request to Claude produces a record with the error message in `error`, the model in `model`, the elapsed milliseconds in `duration_ms` and the API's request ID in `request_id`. The same record has `speed`, `query_source`, `effort`, a timestamp in `event.timestamp`, an ordering counter in `event.sequence` and the standard attributes. To find these records in a telemetry backend, filter on the event named `claude_code.api_error`, whose `event.name` value is `"api_error"`.